# Troubleshooting: `messages.N.output_config: Extra inputs are not permitted` on Amazon Bedrock

**Symptom.** A request to Claude through the InvokeModel API on Amazon Bedrock's `bedrock-runtime` endpoint fails with status 400 and this text:

```
messages.N.output_config: Extra inputs are not permitted
```

The `N` stands for an index in the `messages` array and identifies the `system` message involved.

**Background.** A mid-conversation system message is an entry in `messages` with `role: "system"`. Such a message can carry `output_config.effort`, which changes the effort setting partway through the conversation. This capability is called per-message effort, and it is in beta.

**Check 1: the beta.** The request has to send the `mid-conversation-output-config-2026-07-01` beta. Leaving it out can produce this error.

**Check 2: the model.** The model has to be one that supports per-message effort on `bedrock-runtime`. Sending the beta to an unsupported model can produce the same error. Both conditions must hold, so confirm each one before retrying.

**Related constraints.** Mid-conversation system messages are themselves limited to select models on InvokeModel, and Claude Sonnet 5 does not have them. A team whose model lacks the feature has two paths: move to a supported model, or place its instructions in the top-level `system` field.

Teams on Bedrock's Converse API pass system instructions through that API's top-level `system` parameter. Inserting instructions after a conversation has begun calls for InvokeModel instead.